# Worked example: resolving settings for each fallback attempt

Server-side fallback is a Claude API beta that retries a classifier-refused request on other models. This example uses the `server-side-fallback-2026-07-01` header, under which `output_config.effort`, `output_config.task_budget`, `thinking` and `speed` are settled for each attempt in three steps. The entry's value wins. Failing that, the request's value applies if the fallback model supports it. Otherwise the model's default applies, with no error.

Take this fragment, where `MODEL_A` and `MODEL_B` stand for permitted fallback models and only `MODEL_B` has fast mode:

```json
{
  "speed": "fast",
  "fallbacks": [
    { "model": "MODEL_A" },
    { "model": "MODEL_B", "speed": null }
  ]
}
```

`MODEL_A` sets no speed and can't use the request's `"fast"`, so it runs at standard speed. Writing `"speed": "fast"` on that entry would be different: an invalid value on a supported field returns a 400 error.

`MODEL_B` could have inherited fast mode, but its `null` skips the request's value and leaves the model's default. The exception is `max_tokens`, where `null` just counts as not set. This matters for serialization. A client library that writes unset fields as `null` wipes these settings on all entries, while the SDK omits unset fields.

Thinking adds one more rule. The type `between_tools` isn't allowed in an entry's `thinking`. If a Claude Sonnet 5.5 request that uses `between_tools` falls back to Claude Sonnet 5, that attempt runs with `thinking: {"type": "disabled"}` and no thinking text comes back.

After the call, `usage.speed` shows the speed. The response reveals none of the other resolved settings.